**Q: Doesn't asset-comps only look at ClinicalTrials.gov? I worry about Chinese and Japanese programs being invisible.**

It goes further than that. To catch programs a US-centered search misses, the asset-comps skill in Anthropic's anthropics/life-sciences repository points to the WHO ICTRP search portal, which pools national and regional registries, then the EU's CTIS, China's CDE drug trial platform (chinadrugtrials.org.cn) and ChiCTR, or Japan's jRCT. For products approved only outside the US, it lists EMA, Japan's PMDA, China's NMPA or the sponsor's own announcement.

Claude is told to reach these sites through a search and use the address returned, never building URLs for them. A site that can't be reached or read is noted in `anomaly_flags`, so that it shows in the report's Gaps, and it isn't counted as searched.